A fourth-grade teacher has one fractions lesson and three groups of students working at different levels. She wants versions she can open on her laptop, retype a few problems in, and print. Her need fits the Word path of `k12-lesson-differentiation`, a skill in Anthropic's `anthropics/k12-teacher-skills` GitHub repository, which holds the agent skills included with Claude for Teachers. The skill adapts an existing lesson into tiered versions (below, at and above proficiency level) while keeping core content consistent across tiers.

On the Word path, every document is delivered as an editable Word file. No artifact is created and no Claude Doc is made. What the teacher receives is four files: a teacher plan and three worksheets, one each for groups A, B and C. Since they are Word files, she can edit them herself.